Seeing why an agent chose a tool, what it sent and what came back is possible because the steps are printed in a fixed order: Thought, Action, Action Input, Observation, then a closing Thought and the Answer. The tool name appears under Action and the tool result under Observation, while the closing pair arrives when the agent concludes that further tool calls are unnecessary. In the Claude Cookbook's multi-document agents notebook (LlamaIndex, Python, March 2, 2024, with `claude-opus-5-5`), this loop is the output of each per-city `ReActAgent`.

```python
agent = ReActAgent.from_tools(
    query_engine_tools,
    llm=llm,
    verbose=True,
)
```